**Question:** Our hosted auth service turns down every ID token from Sign in with Claude (beta), and I was about to start rewriting the callback. Is there a quick check to run first?

**Answer:** Yes. Read `alg` in the token's header, which names the signing algorithm, and compare it with the algorithm that your service expects. Anthropic uses ES256 unless the app was switched to RS256. If the values differ, or if you have no library at all, take the first approach that fits:

1. Your library or service expects RS256 but can verify ES256: set it to ES256.
2. It can't verify ES256: switch your app to RS256 in the Claude Console.
3. No library selects the key for you: verify the signature yourself.

After the signature passes, check the token's claims.